An administrator who waits for an email alert would miss a rogue trust anchor on a Claude Enterprise MCP tunnel. Anthropic doesn't email the organization when the tunnel's certificate authority (CA) list changes. Detection therefore falls to the organization: someone must keep watching for a CA that appears without having been added by the team. The check matters because Anthropic validates the proxy's server certificate against those CA certificates.